**Q: Chatty question from a UI person: the partial components in our commerce-agents shopping demo only update when their structure changes. Can they update more often? Also, where does the label on a tool call event come from?**

Yes, they can. In the `shopping_agent_runtime` package of anthropics/commerce-agents, `ui_partial` events carry a component while its call is still streaming. The `eager_partial_frames` setting switches those frames from being sent on structural changes to being sent on every visible change.

The label comes from the tool call itself: a call's `status` line goes out as the `label` of the `tool_call` event. The full list of event types is in `commerce_common/streaming.py`.